Data preparation comes before summarization in Anthropic's approach to processing legal documents with Claude. It consists of extracting the text from PDFs, cleaning that text, and making sure it is ready for Claude to process. Anthropic's example works on a sample sublease agreement in PDF form and performs two cleaning steps on the extracted text: it removes page numbers, and it removes extra whitespace.